**Q: Before we add multi-select prompts to our MCP server, should I expect any new security risk from the enum changes?**

The proposal behind those changes found none. SEP-1330, "Elicitation Enum Schema Improvements and Standards Compliance", is a Model Context Protocol (MCP) proposal created on 2025-08-11 that now has Final status. Its security review identified no security implications, and the stated reason was that the change is purely about schema structure and standards compliance. SEP-1330 moved away from the non-standard `enumNames` property toward JSON Schema-compliant patterns and added multi-select enums next to single-choice ones. That finding covers the design as it was accepted. Later protocol changes are not reflected in the SEP, so the current MCP specification and its changelog hold the authoritative requirements.